**Model profile: deploying Claude Fable 5.2 and Claude Mythos 5.2**

These two models carry exceptions that a platform-level feature list does not show. The platforms in question are the Claude API, Claude Platform on AWS, Amazon Bedrock, Google Cloud Vertex AI and Microsoft Foundry.

**Baseline.** All five platforms have Messages, streaming, tool use, PDF input, citations, search results content blocks, adaptive thinking and effort, extended thinking, 1M context windows, token counting and the bash, text editor and memory tools at GA. On Bedrock, however, Fable 5.2 and Mythos 5.2 are served only on the `bedrock-runtime` endpoint, as are Claude Opus 5.6 and Claude Sonnet 5.6. That endpoint's own limits decide what works, and token counting for Fable 5.2 and Mythos 5.2 on Bedrock is unconfirmed.

**Context management.** Prompt caching with either duration, 5 minutes or 1 hour, is GA on the five platforms, while compaction and context editing are beta on them. Neither Fable 5.2 nor Mythos 5.2 is listed on Bedrock for on-demand, background or keep-tail compaction, so a Bedrock design should not count on those modes.

**Structured outputs.** Structured outputs and strict tool use are GA across the five platforms, with an exception that depends on the organization: Claude Fable and Claude Mythos models cannot use them in a CMEK organization.

**Computer use.** Three tool versions behave differently with Fable 5.2 and Mythos 5.2:

| Version | Result |
|---|---|
| `computer_toolset_20260801` | Accepted wherever computer use is offered |
| `computer_20251124` | Rejected everywhere except Amazon Bedrock |
| `computer_20250124` | Rejected everywhere |

A codebase that deploys either model to several platforms can use the toolset throughout.